pdfplumber is the Python library that the research-agent `pdf` skill (anthropics/claude-agent-sdk-demos) presents for text and table extraction. A document is opened in a `with pdfplumber.open("document.pdf") as pdf:` block. Within it, `page.extract_text()` extracts text with layout, and `page.extract_tables()` returns the tables on a page, each of which can be iterated row by row.

```python
import pdfplumber

with pdfplumber.open("document.pdf") as pdf:
    for page in pdf.pages:
        text = page.extract_text()
        print(text)
```

```python
with pdfplumber.open("document.pdf") as pdf:
    for i, page in enumerate(pdf.pages):
        tables = page.extract_tables()
        for j, table in enumerate(tables):
            print(f"Table {j+1} on page {i+1}:")
            for row in table:
                print(row)
```